**What Claude calls a rendered MCP App UI**

An MCP App's interface can show up inline among the messages, in a panel beside a conversation that remains visible, or across the whole chat area. Claude on the web and Claude Desktop use these three placements, known as the conversation, the side panel and full screen, although the side panel is missing from some organizations and conversations. Wherever it is placed, each single rendered instance of the app's UI is called a view.